**I usually have three other things going while Claude Code works. Does the claude-code-setup plugin suggest anything for people like me, or does it only look at config files?**

It has a suggestion based on how you work. The quick reference of the plugin's claude-automation-recommender skill mostly pairs files and project types with hooks, but its last row pairs a "Multitasking workflow" with "Notification hooks for alerts". A Notification hook runs a command when Claude Code sends a notification, and a matcher filters it by type.

Two matchers suit this case. `permission_prompt` triggers when Claude needs permission for a tool, and `idle_prompt` triggers when Claude has waited 60+ seconds for input. For both, the skill suggests playing a sound or sending a notification.